**"Failed to call tool" in Claude's Microsoft 365 connector**

"Failed to call tool" is the error returned when the Microsoft 365 connector for Claude attempts to access a resource using a Microsoft Graph permission that a Microsoft Entra admin has revoked. Members have a way to avoid those attempts. In their own Microsoft 365 settings, each member can individually turn off specific tools, which prevents Claude from trying a tool whose permission is gone.